`--status` and `--cram` are two of the flags of the `study-plan` skill in the Law Student plugin of Anthropic's claude-for-legal repository. `--status` reports on an existing study schedule: what is scheduled today and this week, the score trend, which subjects are slipping, and the next scheduled session for each subject. `--cram` forces cram mode, which consists of 80/20 high-yield prioritization, daily MBE volume and a taper in the last 2-3 days.

```
/law-student:study-plan --status
/law-student:study-plan --cram
```